**`anthropic.tool_result.content` on a Managed Agents tool span**

`anthropic.tool_result.content` stores the result of a tool use on its OpenTelemetry tool span, and `gen_ai.tool.call.arguments` on the same span stores the arguments. Reading them in a Claude Managed Agents session requires Full content mode rather than the default Metadata only. A span holds up to 0.75 MB of content by default. Over the limit, a tool span drops blocks from the end of the result, and `anthropic.content.truncated` is set to `true`. Destinations of organizations with a HIPAA or FERPA data-handling restriction export only metadata.